An IT administrator named Tomás pushed a company sign-in configuration for the LLM gateway through server-managed settings. Claude Code took no notice of it on any laptop.

The cause is where he put the key. `inferenceIdpOidc`, the Claude Code setting that has developers sign in to an LLM gateway with company accounts, has Managed scope and is read only from a source on the machine itself. Three sources qualify: `managed-settings.json`, the macOS plist, and the Windows HKLM registry.

Claude Code ignores the key in server-managed settings, which explains the symptom. It also ignores it in a per-user registry policy and in the output of a policy helper, so neither is a workaround. Tomás can deliver it through the plist on Macs and HKLM on Windows machines, or through `managed-settings.json`. Each machine needs Claude Code v2.1.347 or later.